**Q: Weird one: our `SessionStart` hook logs sessions in Claude Desktop on 3P where the person never actually sent anything. Why, and which setting turns that off?**

You're seeing the early start. A new session in Claude Desktop on 3P can start while the user is still typing the first message. `SessionStart` hooks and MCP servers then run even if the user never sends that message. Claude itself begins no turn until the message is sent.

No configuration key turns the early start off, so treat a `SessionStart` event as a sign that a session opened, not that a prompt was submitted. Tasks can start early in version 19.56994.0 or later, and Code sessions in an already trusted folder on the device in 19.28495.1 or later.